**Q: Am I right that the caption listener in the Zoom plugin's Windows example can be created without passing any callbacks?**

Yes, both callbacks are optional. The Windows Meeting SDK captions example in the Zoom plugin (`partner-built/zoom-plugin` in the anthropics/knowledge-work-plugins repository) implements a C++ class called `ClosedCaptionControllerEventListener`, and its header gives both constructor parameters a default of `nullptr`. The implementation file declares `using namespace ZOOMSDK;`, and the constructor does nothing beyond storing what it receives: `onTranscription` goes into the member `m_onTranscription`, and `onCaption` goes into `m_onCaption`.

```cpp
using namespace ZOOMSDK;

ClosedCaptionControllerEventListener::ClosedCaptionControllerEventListener(
    TranscriptionCallback onTranscription,
    CaptionCallback onCaption
) : m_onTranscription(onTranscription), m_onCaption(onCaption) {}
```

Each callback type is a `std::function<void(const std::wstring&, unsigned int)>`.